Once a submission portal closes, a grant or RFP response can no longer be changed, and it binds the applicant to delivery, pricing and reporting under attached certifications. A looming deadline is thus no reason to upload a finished package without explicit approval. This reasoning appears in the gotchas file of grant-rfp-writer, a skill in Anthropic's small-business plugin, which lists unapproved submission among the failures to avoid.